The agent fix in a Claude Managed Agents risk detection investigation changes the flagged agent's configuration, for example by turning off tools that it doesn't need. It does not reach sessions that already exist, which keep the tools that they started with. An administrator finishes the job one session at a time, after interrupting any that are running, by updating each session's tools or archiving the session. An archive is permanent, and the archived session can lose its files.